**File transfers and custom connectors**

File transfers are one of the exceptions to the runtime that custom connectors share with directory connectors in Claude. For a custom connector, an MCP server added by its URL, Claude doesn't transfer files. A developer whose server relies on file transfers has to test that feature with a connector added from the server's directory listing instead.